**Can a running toolset get a different approval callable or URL policy?**

Swapping in another approval callable, enabling a different set of member tools, or replacing the URL policy isn't possible on an existing instance of Claude's browser or computer SDK toolset (beta, Python and TypeScript). Decide those settings before you create the object. Each is a constructor option, namely `confirm`, `configs`, and the browser's `url_policy` (TypeScript: `urlPolicy`), and no option of either class can be altered after construction.